**What `web_fetch` is able to open**

`web_fetch`, a tool in Claude Managed Agents (beta), has a restriction of its own: a URL must already have appeared in the session before the tool opens it. Two more limits apply to both `web_fetch` and `web_search`. Each tool has its own domain list, and each is subject to your organization's web search and web fetch settings in the Claude Console. In a `limited` cloud environment, the environment's allowed hosts restrict both tools as well.